Preparing devices for service-account authentication in Claude Desktop on 3P begins in the Google Cloud project. The administrator creates a service account, gives it the Vertex AI User role so it can call models on Google Cloud's Agent Platform (formerly Vertex AI), and downloads the JSON key. Device-management tooling then places the file at one fixed path on every device. This suits a proof of concept or single team rather than broad rollout. The last step is entering that path as the value of `inferenceVertexCredentialsFile`.